**Q: So I ran `mcp-publisher init` and now my `server.json` mentions a `YOUR_API_KEY` I never wrote. Does the MCP Registry want a key from me?**

That item belongs to the generated template and describes an environment variable for your server's package. The template can place this array inside the package entry:

```json
"environmentVariables": [
  {
    "description": "Your API key for the service",
    "isRequired": true,
    "format": "string",
    "isSecret": true,
    "name": "YOUR_API_KEY"
  }
]
```

The item has five fields: `name`, `description`, `isRequired`, `format` and `isSecret`. The template is meant to be edited, and in the MCP Registry quickstart's weather server example the whole array is deleted, along with the comma after the `transport` object. Authentication with the Registry, which is in preview, is a separate step done with `mcp-publisher login`.